Five figures describe webinar engagement in the Zoom plugin's "Usage Reporting & Analytics" guide. Three are percentages given to one decimal place. Attendance rate divides attendees by registrations, counted as participants and absentees together. Q&A participation and poll participation each divide the number of unique participating emails by attendees. The other two are the total number of questions and the average attendance duration.

```javascript
attendanceRate: (attendedCount / registeredCount * 100).toFixed(1),
qaParticipation: (participatedInQA / attendedCount * 100).toFixed(1),
pollParticipation: (participatedInPolls / attendedCount * 100).toFixed(1),
```

These rate lines come from the object returned by `calculateEngagementScore`.